# How to Show Several Participants with the Zoom Video SDK for Windows

These steps follow the `video-sdk/windows` skill in the partner-built Zoom plugin for Claude (repository anthropics/knowledge-work-plugins). The Zoom Video SDK for Windows is a C++ library for custom video applications.

**Step 1: Start your own video on join.** Call `startVideo()` inside the `onSessionJoin` callback. The skill names a missing `startVideo()` call as the cause of video not showing.

```cpp
void onSessionJoin() override {
    IZoomVideoSDKVideoHelper* videoHelper = sdk->getVideoHelper();
    videoHelper->startVideo();
}
```

**Step 2: Give every participant a window.** A multi-user view needs one HWND (Windows window handle) per user. Create a separate window or panel for each person, then subscribe that person's video canvas to it.

```cpp
HWND selfVideoWindow = CreateWindow(...);   // Your video
HWND user1Window = CreateWindow(...);       // User 1's video
HWND user2Window = CreateWindow(...);       // User 2's video

myself->GetVideoCanvas()->subscribeWithView(selfVideoWindow, ...);
user1->GetVideoCanvas()->subscribeWithView(user1Window, ...);
user2->GetVideoCanvas()->subscribeWithView(user2Window, ...);
```

**Step 3: Keep the local user apart from remote users.** Obtain the self-video user with `session->getMyself()`. When you cannot see yourself, the skill's diagnosis is a subscription to the wrong user. The opposite mistake, your own video turning up in the remote list, comes from not excluding self, so test `if (user != myself)` before subscribing a remote participant.

**Step 4: Arrange the windows.** Four layout strategies are listed in the skill:

- a grid, such as 2x2 or 3x3
- a gallery view that scrolls
- a large active speaker with thumbnails
- picture-in-picture